**`updated_at` on a Claude Tag channel**

`updated_at` is a field on the channel object in the Claude Tag API (beta, Claude Enterprise organizations only). Java and PHP name it `updatedAt`, and C# and Go name it `UpdatedAt`. It moves when a setting changes through the API, in claude.ai, or in Slack. Changes that no API response shows can move it too, so a later value is a reason to read the channel again and doesn't prove that a setting changed.